**Q: `run_cell` in the eval-audit-and-sweep skill: if a configuration passes nothing, it crashes on division by zero, right?**

No. The example `run_cell` wrapper in the skill's `sweep.md` (Anthropic's anthropics/cwc-workshops repository) guards against that case: both per-success metrics become `float("inf")` when there are zero passes. The function evaluates one cell, meaning one model, thinking and effort combination, and returns five metrics. `pass_rate` is passes divided by the number of examples `n`, and `cost_per_task` is cost divided by `n`. `cost_per_success` and `secs_per_success` divide total cost and total seconds by passes. `p50_latency` is the middle entry of the sorted per-example latencies in `lats`.

```python
    n = len(examples)
    return {
        "pass_rate": passes / n,
        "cost_per_task": cost / n,
        "cost_per_success": cost / passes if passes else float("inf"),
        "secs_per_success": secs / passes if passes else float("inf"),
        "p50_latency": sorted(lats)[n // 2],
    }
```